**Dropping Claude Fable 5.1 to `low` effort: what do I lose?**

Our literature-survey agent is expensive at `high`, and I fear `low` would wreck it.

**Answer:** The measured loss was small. Anthropic ran Claude Fable 5.1 at three effort levels on DeepResearch Bench II on November 3, 2026. For the 44 tasks that every setting answered and the judge fully graded:

| Effort | Score | Cost per task |
| --- | --- | --- |
| `low` | 60.2% | $3.85 USD |
| `medium` | 62.1% | $4.77 USD |
| `high` | 62.5% | $6.10 USD |

Task by task, `high` beat `low` by 2.3 points (95% interval 1.3 to 3.3), and `medium` beat `low` by 1.9 points (0.6 to 3.1). Most of the gain had arrived by `medium`.